**Q: I'm new to Windows admin work. How do I script machine-wide Claude Desktop policies, and how do true/false settings go into the registry?**

Create the policy key under HKLM first, then add each policy as a value on it. Boolean and integer policies are both stored as DWord values, with 0 for false and 1 for true:

```powershell
New-Item -Path "HKLM:\SOFTWARE\Policies\Claude" -Force
Set-ItemProperty -Path "HKLM:\SOFTWARE\Policies\Claude" -Name "disableAutoUpdates" -Value 0 -Type DWord
Set-ItemProperty -Path "HKLM:\SOFTWARE\Policies\Claude" -Name "autoUpdaterEnforcementHours" -Value 72 -Type DWord
```

The second line leaves automatic updates on. The third sets 72 hours before Claude is forcefully restarted to apply a prepared update. Machine-wide is the recommended level for these Team and Enterprise plan policies. Be aware that Claude Desktop doesn't read the per-user key `HKEY_CURRENT_USER\SOFTWARE\Policies\Claude` while the HKLM key holds any value.